Volunteer coaches in an amateur soccer league enter scores and scorers, and an app built on Claude writes the match recap. One coach wants a small text field, switched off by default, where he can tell the writer how to behave. Another wants a toggle for choosing which tools Claude uses. The developer assumes that features nobody is forced to use can't affect anything.

They do if the offering is to stay non-promptable, which requires the product to enforce limits on what end customers can send or see. One of Anthropic's guardrails is that the builder writes every instruction. End customers don't get to change the system prompt, choose Claude's tools, or add "custom instructions," and making any of these optional is no exception. So the developer declines both requests, keeps authorship of the system prompt, and decides the tool list personally.